Claude's Team and Enterprise plans share a set of administrative features. Both include single sign-on (SSO), domain verification, restricting org creation, central billing and administration, and admin controls for remote and local connectors. They also include enterprise deployment for the Claude desktop app, usage analytics, organization-wide skills deployment, setting org instructions and spend controls. The individual plans (Free, Pro, Max and Ultra) have none of the security and administration features listed for them and no organization-level spend controls.